A draft, a summary or an outline does not count as a finished deliverable when Claude assembles an equity research initiation report with Anthropic's initiating-coverage skill. Claude is told to produce the final report in publication-ready form. That instruction appears under the heading "FINAL REMINDER: NO SHORTCUTS, NO COMPROMISES" at the end of `task5-report-assembly.md`, the reference file for Task 5 (Report Assembly). The skill ships in the equity-research plugin of the anthropics/financial-services repository on GitHub.